**Request to the PKI team: a new CA for our Claude Enterprise MCP tunnel**

We are setting up an MCP tunnel in Claude Enterprise with our own certificates and need a new certificate authority (CA). Please build it to the specification below.

| Property | What we need |
| --- | --- |
| Kind of CA | Self-signed root, private |
| Scope | This tunnel only |
| Key | ECDSA P-384 |
| Signature | SHA-256 or stronger |
| `BasicConstraints` | `CA:TRUE`, with the critical flag |
| `KeyUsage` | Contains `keyCertSign` |
| `SubjectKeyIdentifier` | Included |
| Deliverable | A single PEM-encoded certificate, 8 kB maximum |

**Why not a CA under the corporate root?** That would be an intermediate CA, and intermediates don't meet the tunnel's type requirement. Publicly trusted roots don't meet it either. An existing shared root is also unsuitable, because the CA has to be dedicated to the tunnel.

**Why P-384?** It is the key type to use for a new tunnel CA. The named curves P-256, P-384, and P-521 are the permitted ones for an ECDSA CA key, so please don't substitute a curve outside that set.

**Does the signature rule end with the CA?** It doesn't. If we later ask you to issue a server certificate for the tunnel from this CA, its signature also has to be SHA-256 or stronger.

**Packaging.** Please send the root certificate by itself rather than in a bundle, since the file must contain exactly one certificate. Before delivery, confirm that `BasicConstraints` is really marked critical, because `CA:TRUE` without that marking doesn't satisfy the requirement.